**Looking things up before a meeting**

Yusuf, a marketing analyst at an accounting software vendor, has a review in an hour. He needs campaign figures, the profiles of the buyers his team targets, and details on a few companies, without changing anything.

The Leadfeeder connector for Claude includes retrieval tools for this, all with names beginning `get_`. Campaigns are served by `get_campaign`, `get_campaigns` and `get_campaign_stats`. Buyer personas, meaning those target buyer profiles, have `get_buyer_persona` and `get_buyer_personas`. Companies can be fetched with `get_company` or `get_companies_by_ids`, and `get_account_info` covers the account. Campaigns, personas and companies each have a singular and a plural tool. Yusuf connects Leadfeeder to Claude, signs in with his own Leadfeeder account, and asks for what he needs in plain language.